**The chats I had before joining stay private to me after I move them into my company's Claude workspace, don't they?**

No. Once a personal Claude account migrates into a Team or Enterprise organization, the organization can access whatever moved, old conversations included, the same way it accesses the rest of its data. Its Primary Owner can export that content, for example. Any data retention policy the organization has set applies to the moved data as well. Think about this before you click "Move now," because you can't pick which chats move and the move can't be reversed.